A museum audio-guide companion is deployed on Vertex. Visitors buy special exhibition tickets partway through a conversation, and the team hoped to send a brand-new exhibition tool's full definition at that point.

Vertex and Bedrock Mantle have a single beta header for mid-conversation tool changes, `mid-conversation-tool-changes-2026-07-01`, and it works by reference only. Every tool that might be added must be declared in `tools[]` beforehand, with `"defer_loading": True` if it starts hidden. In Python:

```python
tools = [
    {"name": "get_exhibit_notes", "description": "Get notes for the special exhibition",
     "input_schema": {"type": "object", "properties": {"item": {"type": "string"}}},
     "defer_loading": True},
]

{"role": "system", "content": [
    {"type": "tool_addition", "tool": {"type": "tool_reference", "name": "get_exhibit_notes"}},
]}
```

The system message is appended to `messages[]` after the purchase. Sending a full definition requires `inline-tools-2026-09-15`, offered on the Claude API, Claude Platform on AWS, Claude Models on Google Cloud (Anthropic managed) and Microsoft Foundry. The model must support the feature, as Claude Opus 5.5 does and Claude Sonnet 5 does not.